**Claude Code on cloud platforms, the API, and Enterprise after August 14**

People who use Claude Code through Amazon Bedrock, Google Cloud, Microsoft Foundry, Claude Platform on AWS, the Claude API, or Claude Enterprise are outside the default-mode change that Anthropic set for August 14. That change covers new sessions on Pro, Max, and Team plans, which begin running in auto mode on that date. On the six other offerings, Anthropic says, auto mode remains something to opt in to.